The 1Password connector for Claude Duet puts each login request in front of the user for approval. In 1Password, the user sees which site Claude Duet wants to sign in to. They can then choose the login that Claude Duet may use, or deny the request. The connector's Claude marketplace listing describes this step under the heading "Approve each request".